`user_profile_id` is a conditional field on an `anthropic_access` activity, the Access Transparency event that records Anthropic personnel viewing covered content and arrives on the Compliance API Activity Feed. It is a string in tagged ID format, `uprof_...`, and it names the user profile under which the accessed or preserved content was created. The field appears only when the content was created under a user profile.